**Q: I've been typing `mcp-tunnel-3` all week during this migration. Do the teardown commands use it too?**

No, and this is the moment to drop the habit. `mcp-tunnel-3` is the name of the new install that replaces a Claude Enterprise MCP tunnel marked "This is a beta tunnel". Any removal command that names it, or that runs in its directory, acts on the new install instead of the old one.

To stop the old tunnel, use the old install's own name, which is `mcp-tunnel` by default. If it was installed under another name, use that. Check your working directory too, particularly with Docker Compose, where `docker compose down` must run in the old install's directory. Repeat the stop procedure for each install of the old tunnel.